**Worked example: planning a small test of a Linked billing app**

Priya is building an app that uses Linked billing, a beta feature of the Claude API in which a linked organization is charged by Anthropic for the requests that her app bills to it. The app is not live yet, and she wants to try the whole flow with two colleagues.

**Who can manage the test?** Priya holds the Admin role in her organization, and the app is already set up for Linked billing. Those are the two things needed to test and publish, so she can proceed.

**Which organizations get linked?** A test user has to hold the Admin or Billing role in the organization they link. Marco has the Billing role in a separate organization and links that one. Dana is an Admin of the organization that owns the app, and she may link it as long as the app is not live.

**What will it cost?** Test traffic is paid for with real money. Anthropic charges Marco's organization and Dana's organization for whatever Priya bills to them, the same as for any customer. Both testers must set a monthly spend cap no higher than $50 USD, because they are linking before the app is live. Marco picks $20 and Dana picks $50, and both amounts satisfy the rule.

**Which requests need the beta header?** Requests that send `billing_policy` need the beta header `user-profiles-billing-2026-10-01`. Priya's other Claude API requests, which do not send `billing_policy`, do not need it.